**The Admin API talks about "creating" and "validating" an external key, but I can't find those words in the Claude Console. Are these separate features?**

They are the same two operations under different labels. For a customer-managed encryption key (CMEK) on Claude Platform, the **Add key** action in the Claude Console does what the Admin API's create call for an external key does. The **Verify** action does what the Admin API's validate call does.

In the Python SDK, `client.organization.external_keys.create` therefore matches **Add key**, and `client.organization.external_keys.validate` matches **Verify**. In the API procedure, a third call follows those two and attaches the external key to a workspace.